One system prompt and one tool set may not suit every task once a Claude support chatbot handles incredibly varied work. An alternative gives separate conversations their own system prompts and tools, and passes each customer query through an intent classifier to land in the appropriate one. Classifying takes an additional call to Claude, so latency can go up. The structure a developer creates to carry queries through the classifier and into those specialized conversations is a decision tree.